**Adapting one page for many audiences in Claude Cowork**

One page of material often has to reach readers who differ in level or role. In Claude Cowork, Claude Opus 5.5 can take a single photographed or scanned page and return a finished file for each audience that needs it. The pattern fits a lesson taught at three reading levels, a training document for staff with different amounts of experience, onboarding guides for different roles, and customer documentation for different audiences.

The task has two halves, reading and producing, and Opus 5.5 is suited to both. On the reading side, it examines a page image closely enough to pick up small text, diagram labels and captions. It reads the small print and labels of a photographed or scanned textbook spread reliably, so a teacher can attach the whole spread instead of cropping it to the paragraph or figure of interest. On the producing side, Opus 5.5 is stronger at creating and reviewing its own documents and slides, and its files come back more complete and correct on the first pass.

These two halves explain the model choice. Claude's model families divide the work as follows:

- Opus models are built for tasks that need close reading and end in a finished file.
- Sonnet models are the everyday choice for drafting, planning and back-and-forth on a lesson idea.
- Haiku models are the quick option for a fast answer or a simple rewrite.

A teacher who is still talking through how to introduce plate tectonics is doing Sonnet work. Once the input is a dense page image and the output is a set of documents, Opus 5.5 is the fit.